An organization may need to change Anthropic Human Review for one workspace, or to enforce its settings across all new workspaces. Anthropic Human Review determines whether Anthropic's reviewers can look at automated safety findings. The per-workspace change is made by an Organization Admin and may need as long as 2 hours to take effect. Enforcement for new workspaces is done with a workspace policy. Both are handled at platform.claude.com/data-controls/retention, the Data retention page.